**Q: To report only on our Claude Console organization, I'm dropping every Claude Code analytics record where `customer_type` isn't `api`. That removes the outside usage, right?**

There is no outside usage to remove, and that filter discards rows that belong to you. In the Claude Code Analytics API, `customer_type` takes one of two values, `api` or `subscription`. Whichever value a record carries, it describes usage authenticated against your Claude Console organization. Keep both kinds if you want complete totals for that organization. A `subscription` value also doesn't mean the API covers Claude subscription plans: people who sign in to Claude Code with Pro, Max, Team, or Enterprise have their usage attributed to their claude.ai organization, and this API doesn't return it.